**My notebook changes for the Skills Cookbook run fine on my machine. What should I verify before I commit?**

Work through the six-item testing checklist in `skills/CLAUDE.md`, the guide for the Skills Cookbook in anthropics/claude-cookbooks. Restart the kernel and run all cells, then verify that all file downloads work. Check the `outputs/` directory for the generated files, and validate that those files open correctly in their native apps.

Two items remain after that. Update the `skills_cookbook_plan.md` checklist, and test your changes in a fresh virtual environment. The guide asks for all of this before notebook changes are committed.